Citizens report potholes and broken streetlights through a municipal app, and each report should be triaged by a Claude agent that sometimes calls a tool to look up the street. The developer already set up the agent from a terminal and wonders whether per-report work belongs there too.

It belongs in application code, through the Anthropic SDK. Sessions on the Claude API are dynamic, unlike the relatively static agent definition that the `ant` CLI manages. For each incoming report, the backend creates one session with `sessions.create()`. It follows what happens with `events.stream()`, reacts when a tool call appears, and uses `events.send()` to send events of its own. It then integrates the result into the product, here the triage queue that city staff see.

The CLI calls the same API, so this is a matter of where the calls live.